It is the start of an on-call shift, and a data engineer at a hospital supply distributor finds several warnings waiting from overnight. She would like to see them, hand one to a colleague, and leave a note on another without leaving her conversation with Claude.

Her team runs Monte Carlo, and the Monte Carlo MCP server, listed in the Claude marketplace as "Data & AI observability", includes four alert tools:

- getAlerts
- updateAlert
- setAlertOwner
- createOrUpdateAlertComment

Going by their names, getAlerts retrieves alerts, updateAlert changes one, setAlertOwner assigns an owner, and createOrUpdateAlertComment adds or edits a comment. Querying alerts is the first capability that the listing names for the server, which it says gives Claude direct access to the observability platform. She adds it from claude.com/marketplace/plugins/monte-carlo.